Ask `claude-sonnet-5-6` to compare hotel prices in three cities, and one API request may involve several lookups. The model judges from the prompt that a search is called for, the Claude API carries it out and returns what it found, and the cycle can run again before the turn closes with an answer and cited sources. The searches are performed by the API, which is how the web search tool operates once it is added to a request.